**Pre-launch checklist: self-hosted sandboxes with async tools**

Run through these items before a Claude Managed Agents session with async tools (beta, header `managed-agents-2026-04-01`) handles anything irreversible. With async tools, the agent calls its tools from scripts, and permission policies apply to each of those calls: one that needs confirmation doesn't start until you allow it. That protection depends on the script being unable to supply the confirmation itself. A script can act with any credential that its calls can use, so most items below are about reach.

☐ **No Developer API key is available to the agent.** A script whose calls can use one can confirm its own call.

☐ **No Claude API access token is available to the agent.** The consequence is the same as for the key.

☐ **The worker's AWS or Google Cloud credentials are unreachable from tool calls.** A script whose calls can use a self-hosted worker's cloud credentials can also confirm its own call.

☐ **The cloud metadata server is unreachable from tool calls.** Run the calls in a place where neither the credentials nor that server can be reached.

☐ **No code treats a custom tool's result as proof of approval.** A custom tool's result is sent as a `user.custom_tool_result` event, and a script can send that result itself. In any environment, hosted or not, it needs a call that can use a credential that the API accepts for that event.

☐ **You know which code can use the worker's credential.** In a self-hosted sandbox, any such code can send a custom tool's result too.

☐ **The team expects work to continue during a confirmation.** Only the code that needs the waiting call's result has to wait.